Anthropic-managed storage is where a workspace's Sealed Safety Data might go in the period before its change to customer-owned storage takes effect under Enterprise Frontier Safeguards (beta). During that period, your Amazon S3 bucket might show no new objects under `slab/` or `safeguards-data/slab/`, even when setup succeeded. Claude Platform has one exception. For an existing workspace on Legacy Zero Data Retention (ZDR) that gets its first bucket, Anthropic retains no more of the workspace's data than on Legacy ZDR until the change takes effect.